Create a bucket in your own cloud account, connect it through the Claude Console, then verify that a workspace's Sealed Safety Data is landing there. Those steps describe how an organization keeps that data in storage it owns, with Amazon S3 as one place the bucket can live. Choose the bucket carefully, because whichever Anthropic organization uses it first should be assumed to hold it for good. Anthropic names this feature customer-owned storage and offers it within the Enterprise Frontier Safeguards (EFS) beta.